# Postmortem: a scraper that read placeholders out of a hillclimb report

**Context.** Hillclimb eval reporting, part of the Claude API skill's eval tooling, has two components. An adapter reads the run directory in whatever layout it has, and a renderer builds `report.html`. The only thing that passes between them is `state.json`, which follows state schema v2.

**What happened.** An engineer wanted transcript text for a side analysis and parsed the data embedded in `report.html`. Many long strings came back as short tokens shaped like `"\u0001S:<key>"`, and several tool outputs ended early.

**Cause of the tokens.** The embed deduplicates text. A string of 1 KB or more that repeats across transcripts is kept once in a map named `strtab`, typed `{ [key]: string }`, and its occurrences become references to a key in that map. When the report loads, `hc-adapt.js` resolves those references. The scraper bypassed that step and saw them unresolved.

**Cause of the short outputs.** Tool payloads larger than 24 KB are clipped in the embed, which carries a pointer to the trace file instead of the full text.

**A dead end during debugging.** The engineer searched both output files for adapter diagnostics and found nothing. The `warnings`, `errors` and `trace_stats` arrays exist only in the value that `load()` returns in memory. `build-report.mjs` prints them to stderr under `--check` and removes all three before writing either file, since they may contain absolute paths and filesystem error text.

**Changes made.**

- The analysis script now reads `state.json`, where `strtab` never appears.
- For clipped tool payloads, it follows the pointer to the trace file.
- Questions about adapter problems are answered by watching stderr under `--check`.